# Change review: unblocking a form POST to storage.googleapis.com in Claude Tag

**Proposal.** A web page that Claude opened sends a form-body `POST` to `storage.googleapis.com`. Claude Tag refuses it because the Google Cloud identity was connected with **Block requests that mint new credentials** selected. The author wants either to untick that checkbox or to add the host as an allowed domain with default settings.

**Comment 1: unticking.** That setting is chosen when the identity is connected. Clearing it means clicking **Remove** on the identity in the **Cloud roles** table and reconnecting without the checkbox. Since the block only supplements IAM, the identity's IAM permissions need review beforehand.

**Comment 2: precondition.** Allowing the host without a credential fits when the page sends the request and Claude has no need for the Google Cloud identity on that host. Please confirm the second part.

**Comment 3: missing first step.** The connection's **Allowed hosts** contains `*.googleapis.com`, which covers this host. In **Edit connection**, replace the wildcard with the hosts where the identity is needed, or remove the connection if none would be left. Every other connection and connector in the channel covering the host needs the same treatment.

**Comment 4: defaults.** A new allowed-domain entry is **Read-only**. Before **Add**, open **Advanced**, set **Methods** to **Custom** with `POST` plus whatever else Claude needs, and, because this host is shared, list path beginnings such as `^/example-bucket/` in **Path patterns (optional)**. These limits bind even if the channel's environment allows the host.

**Comment 5: risk.** Check that the paths name our own bucket or project. On a shared host where they don't, Claude could send data to other Google customers' projects, and no path pattern stops it.